One tile on a publisher's cost dashboard dropped to zero the day its developer migrated from the legacy Claude Enterprise reports. The tile sums rows whose product string equals `"claude-tag"`, and the team had certainly kept using Claude Tag.

The spelling of the returned value changed. The legacy reports label Claude Tag usage with a hyphen, `product: "claude-tag"`. The Usage and Cost Analytics API (beta) labels it with an underscore, `product: "claude_tag"`. Code that compares response values has to match the underscore form.

Request filters are more forgiving. The new API's `products[]` parameter accepts either spelling, so `products[]=claude-tag` and `products[]=claude_tag` both select Claude Tag usage on `/v1/organizations/analytics/usage` and `/v1/organizations/analytics/cost`. The developer can leave existing filters alone and fix the string comparison in the tile.